**Cloud session (Claude Code)**

A cloud session is a Claude Code session that runs on cloud infrastructure instead of your own machine. Because of that, it keeps running after you close your laptop. By default, Anthropic manages the infrastructure it runs on. The alternative is a self-hosted environment, which your organization operates.